A high-school robotics teacher has a box of new M5Stack boards and wants to know what happens between plugging one in and handing it to a student. The m5-onboard skill, part of Anthropic's cwc-makers plugin in the claude-plugins-official repository, provisions an M5Stack ESP32 device in six stages. Detect (`detect.py`) finds the serial port and confirms the chip. Identify, also in `detect.py`, suggests a firmware variant. Fetch firmware (`fetch_firmware.py`) downloads UIFlow 2.0, and Flash (`flash.py`) writes it to the board. The last two stages are optional: Install apps (`install_apps.py`) copies MicroPython files over, and Smoke test (`smoke_test.py`) runs an I2C scan, an LCD test pattern, a speaker beep and a button read. The orchestrator `onboard.py` drives the sub-scripts in order; the default command for a fresh Cardputer-Adv is:

```
python3 scripts/onboard.py --apps buddy
```